An admin panel for a restaurant-review moderation tool lets operators choose a main Claude model and a backup for declined requests. Its C# developer currently fills both dropdowns with the same full list and wants to know whether every pairing is valid.

For Sonnet, most pairings are not. The backup is sent through the array form of server-side refusal fallbacks (beta), and Sonnet requests may name only certain models there. A `claude-sonnet-5-5` request may name `claude-sonnet-5` alone. A `claude-sonnet-5-6` request may name `claude-sonnet-5-5` and `claude-sonnet-5`, and nothing else. An Opus backup such as `claude-opus-4-8` is allowed for neither.

On the beta messages call, this setting is valid for both Sonnet models:

```csharp
Fallbacks = new([new("claude-sonnet-5")]),
Betas = ["server-side-fallback-2026-07-01"],
```

The parameter is documented only for the Claude API and Claude Models on Google Cloud (Anthropic managed).